# Self-check: six questions on reading a Managed Agents stream in C#

The questions concern the beta Claude Managed Agents API under `client.Beta.Sessions.Events`. Here `stream` is a session's open event stream, `e` is one item from `stream.Enumerate()`, and `permission` is `e.EvaluatedPermission?.Raw()`.

1. What expression does the loop switch on to tell event types apart?
2. How is the text pulled from a `BetaManagedAgentsAgentMessageEvent` named `message`?
3. A `BetaManagedAgentsAgentCustomToolUseEvent` with no result yet arrives. What happens for `"allow"`, `"ask"` and `"deny"`?
4. What happens if that call's `permission` is null?
5. A call pauses overnight, with nobody watching. What does the approval function return?
6. Which of the error, idle and terminated events end the loop?

## Answers

1. It switches on `e.Value`, which holds the concrete event.
2. Each block is unwrapped and filtered: `message.Content.Select(b => b.Value).OfType<BetaManagedAgentsTextBlock>()`.
3. With `"allow"` the client runs the tool at once. With `"ask"` it obtains a decision and sends a confirmation. With `"deny"` it does nothing, since the server answers a denied call.
4. The client throws and leaves the tool unrun, as it does for any value outside those three.
5. It returns a denial. When the run is being watched, the function asks a person or applies the developer's own rule. Allowing every paused call is never acceptable.
6. `BetaManagedAgentsSessionStatusTerminatedEvent` ends it in every case. `BetaManagedAgentsSessionStatusIdleEvent` ends it when `idle.StopReason.Value is not BetaManagedAgentsSessionRequiresAction`. `BetaManagedAgentsSessionErrorEvent` does not: log `error.Error.Type.Raw()` and keep reading, because an idle or terminated event follows if the session gives up.